**Why a useful answer can still fail an evaluation**

Plenty of plausible implementation advice does not earn a passing grade if the reference answer's main points are absent. One generated answer covered the general process of using tools, yet never mentioned providing a single tool, setting `tool_choice`, or writing the tool's name and description from the model's perspective, and it was graded incorrect. Omitting key points was grounds for failure in the recorded end-to-end evaluation of the Claude Cookbook's "Retrieval augmented generation" guide from July 2, 2024, where the grading model comparing answers with references was Claude 3.5 Sonnet.